The restock skill in Anthropic's Small Business plugin, which turns sales and stock data into a reorder decision, tells Claude not to report units without dollars. A quantity to reorder is therefore meant to appear with its dollar figure. The skill's stated reason is that the business owner reading the plan is deciding about cash, not pieces.